**Does `/v1/tunnels` get either ZDR or HIPAA coverage?**
*Just need a yes or no for each.*

No for both. `/v1/tunnels` is the endpoint named in the data handling status for MCP tunnels on Claude Platform, the feature that connects a workspace to your private Model Context Protocol (MCP) servers. Its zero data retention (ZDR) status is "Not eligible," and its HIPAA status is also "Not eligible." MCP tunnels are a research preview on the Claude API, offered as-is with no uptime, support, or continuity commitment, and the underlying transport comes from a third-party network provider, Cloudflare. Treat `/v1/tunnels` as falling outside both ZDR and HIPAA eligibility.